Ines has a few simple event-triggered scripts working in her Claude Code plugin and wants to go further. She'd like tested designs to copy, a path for upgrading what she already has, and material on harder cases.

The hook-development skill in the plugin-dev plugin, which covers hooks, the automation that runs in response to Claude Code events, includes three reference files for detailed patterns and advanced techniques. `references/patterns.md` collects common hook patterns, described as 8+ proven patterns. `references/migration.md` covers migrating from basic to advanced hooks. `references/advanced.md` covers advanced use cases and techniques.

Each of her goals lines up with one file. Ines would open `references/patterns.md` for designs to reuse, `references/migration.md` to upgrade her existing basic hooks, and `references/advanced.md` for the harder cases.